Kenji maintains infrastructure for a travel startup. Months ago he opted his agent's memory container into an extra preview feature through a request header, and now the API no longer accepts that value.

The setting involved is `betas`, an optional list of strings on the `anthropic_beta_memory_store` resource in the Anthropic Terraform provider. Its values go into the `anthropic-beta` header in addition to two other sources: `agent-memory-2026-07-22`, which the resource always sends, and the provider's own `betas`. Kenji therefore never has to list `agent-memory-2026-07-22` himself.

Changing only this list updates the resource in place. When the API stops accepting a value, the fix has two steps. He corrects the list, then runs:

```shell
terraform apply -refresh=false
```